Some credentials and domain entries in a Claude Tag bundle have to be edited in claude.ai, even though the beta Claude Tag API (Claude Enterprise plans) has endpoints such as `POST /bundles/{bundle_id}/credentials/{id}` and `POST /bundles/{bundle_id}/domains/{id}`. A bundle groups this access for Claude and attaches to a Slack channel. When automation hits one of these items, move the change to claude.ai. The response marks the case in `error.details.error_code`, with `credential_read_only` for a credential and `domain_read_only` for a domain entry.